Late on a Friday, Kofi finishes filling in the Canvas form for connecting his campus's Canvas LMS to Claude for Education. His checklist says the next stage needs an ID number, yet he has not seen one so far, and he is unsure whether the form is really done.

Two actions complete the Developer Key for the Claude LTI, the LTI 1.3 integration between Claude for Education and Canvas. Kofi first clicks "Save," and the Client ID for the key is generated at that step. He then toggles the key's state to **On**.

The Client ID is used twice afterward: once to install the Claude LTI as an app in Canvas, and once to enable Canvas in Claude for Education organization settings.